`svid.token` is the JWT-SVID string that py-spiffe returns from Idira Secure Workload Access (SWA), and its second segment holds the claims used in Claude API Workload Identity Federation. In a token provider setup, set `SPIFFE_ENDPOINT_SOCKET`, then run this Python to pad and decode that segment. SWA issues nothing to a debug container or host shell that the node group's policy doesn't match.

```python
import base64, json
from spiffe import JwtSource

with JwtSource() as source:
    svid = source.fetch_svid(audience={"https://api.anthropic.com"})
payload = svid.token.split(".")[1]
claims = json.loads(base64.urlsafe_b64decode(payload + "=" * (-len(payload) % 4)))
print("iss:", claims["iss"])
print("sub:", claims["sub"])
print("aud:", claims["aud"])
print("lifetime (seconds):", claims["exp"] - claims["iat"])
```